In the inventory-planner skill of Anthropic's Small Business plugin, the handoff of approved purchase orders (POs) to accounts payable depends on what is connected. With QuickBooks or NetSuite connected, approved POs go into the ledger so the `ap-processor` skill can run the three-way match when the bill arrives, comparing what was ordered, what showed up and what was billed. When they are not connected, Claude keeps the POs as files and tells the owner these are the matching record. The skill warns that a PO nobody can find later cannot catch an overbilling.